Creating a sub account, listing sub accounts, getting a sub account's details and disassociating one are all Zoom APIs grouped under a single classic OAuth scope. That same scope also covers "Update options", "Update the account owner", "Get plan usage", "List upcoming renewal accounts", the two lookups for managed and trusted domains, and uploading and deleting virtual background files. In the Zoom plugin's reference in the knowledge-work-plugins repository, the scope is `account:master`, labeled "View and manage sub accounts".